Ticket routing with Claude begins with a study of how the support team routes tickets today, before anything is automated. Useful questions include which criteria determine the SLA (service level agreement) or service offering, and whether routing decides the support tier or product specialist. It also helps to ask which automated rules or workflows already exist and in what cases they fail, how edge cases or ambiguous tickets are handled, and how the team prioritizes tickets. Knowing more about human handling makes it easier to work with Claude on the task.